**Giving every deployment-started session a spend ceiling**

When sessions come from a deployment in Claude Managed Agents (beta), each of them can still be held to a hard spending limit. There is no second format to learn: the object that caps one session, with `type` set to `"limit"` and a `max_list_cost` made of an `amount` in US cents and the `currency` `USD`, is accepted by deployments too. Set that budget on the deployment, and every session it starts receives it.